**Is there a bare-bones example anywhere for getting a Zoom Team Chat app running with Rivet? I just want the smallest thing that boots.**

Yes. Anthropic's knowledge-work-plugins repository on GitHub has a Zoom plugin in its partner-built folder, and that plugin's rivet-sdk skill contains an example titled "Getting Started Pattern (Single Module)". It is a minimal Zoom Rivet bootstrap for Team Chat, and it supports OAuth installation. The example works with one client only, `TeamChatClient` from the `@zoom/rivet/teamchat` package path. Its file is `partner-built/zoom-plugin/skills/rivet-sdk/examples/getting-started-pattern.md`. Beyond the bootstrap code, it lists the Zoom Marketplace wiring the app needs and shows one way to extend it with API calls.